Richpanel makes its data on model performance and cost public in two places. One is its AI model leaderboard for customer support, at https://www.richpanel.com/leaderboards/models. The other is its customer support benchmark, at https://www.richpanel.com/leaderboards/support-benchmark. Richpanel is a helpdesk whose customers choose among Claude, GPT and Gemini for their AI, and it publishes how each model performs and what it costs.